Arjun maintains a small web app and uses Claude Haiku 4.5 in Claude Code for his coding work. A friend on the Pro plan told him the model had vanished from the Claude chat app in late October 2026, and Arjun started planning to move his workflow to something else.

He does not need to. The removal on October 29, 2026 took Claude Haiku 4.5 out of the model selector, the menu for picking a model, in chat, Claude Cowork, and Claude Design on the Free, Pro, and Max plans, where Claude Haiku 5.5 replaced it. Claude Code was outside that change, and Haiku 4.5 is still available there. Arjun can keep working with Haiku 4.5 in Claude Code as before. Team and Enterprise plans and Claude Platform (API) were also left unaffected.